# FAQ: the fields of an `mcp_toolset` in the Claude Messages API

These answers cover the MCP connector, the beta feature through which the Messages API reaches remote Model Context Protocol (MCP) servers without a separate client.

**Where does tool selection go if `mcp_servers` already lists the server?**
An `mcp_servers` entry holds connection details such as the URL and token. Tool selection belongs to the MCP toolset (MCPToolset), an entry in the request's `tools` array that decides which of the server's tools are enabled and how they are configured.

**Which fields are mandatory?**
Two are required. `type` must be `mcp_toolset`, and `mcp_server_name` must match a name in `mcp_servers`. The other four fields, `default_config`, `configs`, `cache_control` and `tools`, are optional.

**How do `default_config` and `configs` differ?**
`default_config` is a single object applied to every tool in the set. `configs` maps tool names to configuration objects, and each entry overrides the default for the tool it names:

```json
{
  "type": "mcp_toolset",
  "mcp_server_name": "example-mcp",
  "default_config": { "enabled": true, "defer_loading": false },
  "configs": {
    "specific_tool_name": { "enabled": true, "defer_loading": true }
  }
}
```

**Can a toolset take part in prompt caching?**
Yes. The optional `cache_control` object configures a prompt caching cache breakpoint for that toolset.

**Why does a toolset have a `tools` array of its own?**
The inner array is a pinned copy of the server's tool list, and it is separate from the request's top-level `tools`. A server can change its tools at any time, and pinning keeps such a change from altering what Claude receives partway through a conversation.

**Does pinning work with every connector version?**
No. It needs the `mcp-client-2026-09-15` or `mcp-client-2026-11-21` beta header, and `mcp-client-2025-11-20` does not support it. Send one MCP beta header that your platform accepts.